**Design note: what the application does and what Claude does in a Skills request**

Our presentation feature relies on Agent Skills, which add specialized expertise to Claude through the Claude API. This note separates our code's duties from Claude's, using the Python SDK request below.

```python
response = client.messages.create(
    model="claude-opus-5-6",
    max_tokens=16000,
    container={
        "skills": [{"type": "anthropic", "skill_id": "pptx", "version": "latest"}]
    },
    messages=[
        {
            "role": "user",
            "content": "Create a presentation about renewable energy with 5 slides",
        }
    ],
    tools=[{"type": "code_execution_20260521", "name": "code_execution"}],
)
```

**Our side, before the call.** We select the model, set `max_tokens` to 16000, list the PowerPoint Skill under `container`, enable the code execution tool and describe the task in ordinary language. The user message never names the Skill.

**Claude's side.** Given this request, `claude-opus-5-6` matches the task to the relevant Skill automatically: a request for a presentation points to the PowerPoint Skill. Skills follow progressive disclosure, in which Claude first knows only a Skill's name and description and takes in more when the Skill proves relevant. Loading the full instructions after the match is the second level. Claude then runs the Skill's code to build the slides.

**Our side, after the call.** The finished deck is a file saved in the code execution container. We take the file ID from the reference in the response and download the deck with the Files API.

**Room to grow.** Anthropic's pre-built Skills are not the limit. If the product later needs a specialized task, we can upload a custom Skill of our own through the Claude API. Skills are also usable in Claude Code.